# Handover note: looking after our build agent's memory directory

You are taking over an agent that develops software across many sessions using Claude's memory tool. Our application runs every file operation the model requests under `/memories`, so the upkeep described here belongs to us.

**What lives in the directory.** The progress log says what has been done and what comes next. The feature checklist fixes the scope. One entry points to the project's startup script. A new session reads all of this first, which saves it from exploring the code base afresh or retracing decisions already made.

**What a tick on the checklist means.** The agent handles one feature at a time, and a feature is marked complete only after end-to-end verification shows it working. If you find an item ticked because the code merely exists, untick it. The log is useful to the next session only while it stays accurate, and this rule protects that accuracy.

**What to do as files grow.** A progress log lengthens over a long project, and two separate limits apply. The first concerns storage: we track file sizes and cap how large any memory file can become. The second concerns reads: our handler limits the number of characters a single `view` command returns. Claude can fetch the remainder in pieces with `view_range`, so a capped read does not cut it off from the rest of the file.

**What to throw away.** A periodic job deletes memory files that have not been accessed for a long time. The size cap, the character limit and the age threshold are values that we chose ourselves, so revisit them if the project's needs change.